**Output of an `--environment` dispatch**

`claude -p "<prompt>" --environment <environment-id> --output-format json` (Claude Code v2.1.224 or later; self-hosted environments are in public beta on Team and Enterprise plans) has three outcomes. A created session prints one JSON line such as:

```json
{"ok":true,"session_id":"session_...","title":"...","url":"...","pool_id":"..."}
```

Failed session creation prints this line and exits with status 1:

```json
{"ok":false,"error":"..."}
```

Some earlier errors, such as cloud sessions being unavailable for the organization or a missing prompt, appear on stderr with no JSON line, also with exit status 1.